Buffering and the idle timeout are two proxy settings to adjust for uploads to the Files API, which is in preview on self-hosted Claude Managed Agents servers. For `POST /v1/files`, the request that uploads a file, buffering should be turned off and the idle timeout should be longer than 10 minutes. These settings accompany the size and duration allowances for the same request: 500 MB bodies and 50-minute requests.